**Q: Does Claude's Build with WordPress plugin tie into any WordPress tool for previews?**

WordPress Studio is the one its usage notes name. The listing for Build with WordPress, a plugin in the Claude plugin marketplace on claude.com, states that it "Works with WordPress Studio for previews and deployment." That gives WordPress Studio two roles alongside the plugin: previewing what you have built with Claude, and deploying it. Previewing and deploying also appear elsewhere in the listing, which says the plugin's skills for WooCommerce and Jetpack let you add commerce, preview and deploy.